**No Grants page in my Claude Console. Bug?**

There are two ordinary explanations. The first is that your organization does not have a grant yet, since grants appear only after Anthropic issues one to an organization that applied for a program, such as the Cyber Verification Program, and was approved. The second is that you are not an organization Admin, and other roles cannot view or manage grants in the Claude Console. Contact your Anthropic account team or your organization's admin to find out which case applies and to resolve it.